**How an MCP client knows how to parse a result**

To decide how to parse a result object, a Model Context Protocol (MCP) client reads a string that names the result's type. Any server implementing version 2026-07-28 is obliged (MUST) to provide that string, including in the `DiscoverResult` it returns for `server/discover`. Older servers, built on earlier protocol versions, leave it out; in that case the client MUST act as though the value were `"complete"`. The field holding this string is `resultType`.